Allowing `github.com` in a sandbox's domain allowlist gives a sandboxed process the ability to push to any repository, which is a route for exfiltrating data. The case shows that limiting network access by domain may still leave exfiltration vectors open. Prevention is possible by inspecting and filtering specific API calls, using a custom MITM (man-in-the-middle) proxy with certificates set up properly. Both the warning and the remedy come from the README of Anthropic Sandbox Runtime (srt).